# Help desk Q&A: `AADSTS50011` in the Windows sign-in dialog

These answers cover the local Microsoft 365 connector in Claude Desktop on 3P, which on Windows signs users in through the OS identity broker when the device is set up for it.

**Why does every sign-in attempt end at `AADSTS50011`?**
The local-mode app registration in Microsoft Entra lacks the broker redirect URI. The Windows broker displays that Entra error inside its own dialog, and the error returns on each try until the URI is registered.

**We run `microsoftAuthBroker` at `auto`. Shouldn't the browser open instead?**
Not in this case. On Windows a missing broker redirect URI never triggers the browser fallback, because closing the error dialog is treated as the user canceling, and a cancellation does not start a fallback.

**Will the log show anything about a fallback?**
The connector writes a `local_auth_broker_fallback` event to its log file when it moves from broker to browser. No such move happens here.

**What is the real fix?**
Register the broker redirect URI for Windows, plus the one for each other operating system in your deployment, and make sure each device meets the broker requirements. While editing the registration, remove `msauth.com.anthropic.claudefordesktop.helper://auth` if it appears, as Claude Desktop has no use for it.

**Can we change `microsoftAuthBroker` as a workaround?**
The key takes three values: `auto` (the default) prefers the broker and uses the browser where none is available, `disabled` always uses the browser, and `required` fails sign-in when the broker is unavailable. Setting `disabled` does route sign-in to the browser. However, device-based Conditional Access policies block the resulting tokens unless the browser provides the device identity.